Before approving a rollout, a security analyst at a software company asked one question: when Claude links an employee to a work app with no login screen, what does it verify first? His team's apps normally ask for a second factor at sign-in, and he wanted to know whether Claude looks at that.

For Claude auto-connect, the feature that connects members to supported apps on first use when their email matches an account there, the check is narrow. Claude checks organization membership only. It does not check SSO (single sign-on), MFA (multi-factor authentication), or the connector's own sign-in rules.

His review therefore records that Claude confirms the person belongs to the organization and performs none of those other three checks. The feature is generally available on eligible Team and Enterprise plans and applies to a supported connector once an admin turns it on.